**Mock interview: MCP tools and the Claude prefix check**

**Interviewer:** Your agent runs on `claude-mythos-5-2`, Claude Mythos 5.2, which has preserved thinking. Ten turns in, an MCP server connects and brings new tools. What do you do with them?

**Candidate:** I don't put them in `tools`. The prefix check compares what came before each thinking block that I send back, and `tools` is part of that. I leave the parameter as it was and add the new tools in a system message. I'd handle removing or rewording a tool the same way.

**Interviewer:** Suppose you use the MCP connector, and your code is strictly append-only: assistant turns resent verbatim, `system` and `tools` built once, updates only at the end. Are you finished?

**Candidate:** Not yet. With the MCP connector there's one more condition. I have to pin each server's tool list before I can call the app unaffected.

**Interviewer:** The lists are pinned. Traffic leaves through the company gateway. Does that matter?

**Candidate:** It can. The append-only habits cover me only if nothing rewrites the request on the way. For any library, proxy or gateway in the path, I'd compare what it sends with what my code sent.

**Interviewer:** And if the tests never show a 400, can you drop the error handling?

**Candidate:** No, and I wouldn't read the quiet as proof either. Whether a failed check produces a 400 error depends on the model. The defensive design covers both the 400 and the case where the check fails and no error comes back.